Suppose a Model Context Protocol (MCP) server used from Claude Desktop has trouble connecting, has a problem in its configuration, or hits an error while running. Each of these falls into a category that the app records, and message exchanges are recorded too. The place to look is Claude Desktop's MCP logs, which cover connection events for servers, issues with configuration, errors at runtime, and exchanged messages.